Two teammates working on a museum audio-guide chatbot, which runs on the Claude API, both say they want to fix the prompt for speed. One plans to delete background material that the prompt carries. The other plans to rephrase the instructions now that the model and effort setting are settled.

They are pulling different levers, which is the `/claude-api latency-optimize` term for changes that move part of the wait. Making the prompt shorter falls under the input-tokens lever, where the questions are what the prompt holds, what could go, and which part of the wait a shorter prompt moves. Changing wording after model and effort are settled falls under the output-tokens lever. Wording can shorten the wait in some places and not in others, so the workflow first answers for the actual code. `/claude-api prompt-audit` supports the first plan, and `/claude-api hillclimb` supports the second, given a runnable eval.